**How can I check my Claude Code marketplace's `renames` map before pushing?**

Validate it from your shell after each edit:

```
claude plugin validate .
```

The `renames` map in `marketplace.json` links former plugin names to current ones, and the validator checks those chains. It rejects two kinds of problems: a chain that loops back on itself, and a chain whose last stop is neither `null` nor a name listed in `plugins`. Either one produces this error:

```
renames.<name>: chain does not resolve
```

To fix it, make the chain finish at a plugin that's in your catalog, or at `null` if the plugin was removed.